# Glossary: terms for vision tooling with Claude Fable 5.1

**Complex visual input.** An image with a lot of fine content, such as a dense chart. If Claude Fable 5.1 overlooks detail in its answers about such an image, the recommended response is to supply tools that let it crop and zoom.

**Iterative analysis.** The repeated cycle of analyzing an image, cropping a part of it, and visually verifying what is there. Claude Fable 5.1 does its best work on complex visual inputs when it can go through this cycle.

**Container setup.** The fuller of two ways to enable that cycle. The model runs as an agent with access to a container, and this arrangement delivers the full benefit. The container holds the raw visual files, whether images or videos.

**Image-processing libraries.** Basic libraries supplied inside the container alongside the raw files. PIL and OpenCV are two examples.

**Crop tool.** The lighter of the two ways. It is a single tool that returns a chosen region of the image, cropped and enlarged, so that Claude Fable 5.1 can study specific details in greater depth. It helps even on its own, and it suits projects for which running a container is too much overhead.

**Crop tool recipe.** A working definition of such a tool, available at https://platform.claude.com/cookbook/multimodal-crop-tool.

**Test-time compute.** The computation spent while the model is working on a request. A tool that hands enlarged crops back to Claude Fable 5.1 scales test-time compute with image tokens, the tokens that represent images in the model's input.